Guests using a hotel's concierge chat say "I'm in room 412", ask a follow-up a moment later, and get asked for their room number again. The backend forwards only the newest message to Claude on each call.

The Claude Messages API is stateless: a request contains everything the model sees of the conversation, and earlier calls are not remembered. A multi-turn chat therefore has to send the full history every time. The exception is a conversation that uses a message thread.

For the concierge, written with the TypeScript SDK, the fix is to keep an array typed as `Anthropic.MessageParam[]` for each guest. The backend adds the guest's message with role `user`, passes the whole array as `messages` to `client.messages.create`, and adds Claude's reply with role `assistant` before the next turn.